Answers with stated grounds that can be used in real-world legal work are what one Claude marketplace listing promises lawyers and corporate legal professionals. It gives two reasons: every output carries citations, and every output is based on highly reliable sources. The Japanese text puts the first point as 「すべての出力には出典が明記され」. The product making this claim in its listing is Legal Brain Agent, from Bengo4.com.